Code that must react when Anthropic refuses a Workload Identity Federation exchange can read the HTTP status and the response body's error details from what the Anthropic SDK reports. Outside C# and PHP, the request ID comes too, located on the error itself, in the exception's response headers, or in the message. PHP code handles `OAuthException`, C# code `WorkloadIdentityException`, Java code `UnexpectedStatusCodeException`, Go code a returned `error`, and Ruby code `Anthropic::Credentials::WorkloadIdentityError`. Apart from those language-specific names, the type to catch is `WorkloadIdentityError`.